An estimator at a job shop has confirmed the model for a machined bracket and now needs machining time for the quote. She wants to know which steps run between the model and that number.

In the Claude for Manufacturing plugin, this is the CAM path of the `quote-build` skill, which works on the model that `rfq-to-quote` built. The plugin's CAD adapter reference (`cad-adapter.md`, in the `design-space-explore` skill) defines five operations that every CAD backend has to expose for it:

1. Create setup: machine class, stock and work coordinate system, one per `setups` row of the geometry estimate, with stock-to-leave set explicitly.
2. Create operation: strategy, tool, geometry selection and feeds, in `op_seq` order.
3. `generateToolpath`, which starts generation.
4. Read toolpath: points along the path, for the geometry check.
5. `getMachiningTime`: cycle time per operation.

Fusion is the CAD backend that the plugin reaches today.